**Q: What made large language models like Claude possible? Was it one big breakthrough?**

No single breakthrough accounts for it. Modern large language models (LLMs), the kind of generative AI that Claude belongs to, came from three developments:

1. **The transformer architecture**, which is the design these models are built on.
2. **Vast training data**, meaning the enormous body of examples the models learn patterns from.
3. **Massive compute**, meaning very large amounts of computing power.

If you need a short way to remember the list, think of design, data, and computing power. Anyone who credits only the architecture, or only the size of the data, is leaving out part of the explanation for how models like Claude came about.